Effort is the Claude Platform setting to lower first when responses need to be faster or cheaper. At lower effort Claude is still able to think, meaning reason before answering, when the rare hard request arrives. Turning off thinking removes that up-front reasoning, and many Claude models don't allow it at all. For both reasons, reducing effort is a better first step than switching thinking off.